A genealogy service gives Claude tools for searching census records, ship manifests and parish registers. Each lookup can change the plan: a mismatched birth year means the next search should target a different person. The developer is considering an extra request after every lookup, just to ask Claude to reflect on what came back.

Claude Platform already covers this with interleaved thinking. Thinking is the step in which Claude works through a problem before answering, and when Claude uses tools it can also think after each tool result. That after-each-result reasoning is what the word "interleaved" names. It gives Claude room to weigh the mismatched year before choosing the next search.

The app has one duty in the Messages API loop: thinking blocks are required when tool results are returned. It should add the whole response to `messages` and send those blocks unchanged, even the empty ones.